**Once a Claude Code cloud session gets going, is it a black box? Does Claude check its own work, and can I step in if it heads the wrong way?**

You keep visibility, and you can intervene. After the cloud environment, an isolated virtual machine with your GitHub repository cloned into it, is ready, Claude starts on the task. It reads your code, makes changes, writes tests, and runs commands to verify what it has done. Meanwhile, the web interface lets you monitor progress and offer guidance when you think it's needed. Doing so is optional, since a cloud session continues without supervision.